When a matter is active or reasonably anticipated and its log row shows `legal_hold.issued == false`, the Litigation Counsel plugin (`litigation-legal`) in anthropics/claude-for-legal requires a first hold to be issued. Claude gathers four things for it: scope, custodians, date range and systems. The results are a draft named `legal-hold-v1.docx`, updated `legal_hold` fields, a new history entry, and a `next_refresh` date set six months ahead by default. This is the job of the `--issue` flag on `/legal-hold`.